**Deciding when social posts go out, with Claude**

Planning a week of social media content and choosing when each post appears are tasks that a user can hand to Claude through a marketplace integration. The user may ask for posts to be scheduled at their best times, ask for publication right away, or ask for the coming week to be planned on their content calendar. These requests become available with the social media scheduler Typefully connected.